The dcf-model skill in Anthropic's financial-services repository tells Claude to have projection rows in a discounted cash flow (DCF) model reference a consolidation column, such as "Selected Case", which pulls values from the Bear, Base and Bull scenario blocks. Revenue growth then uses the first pattern below, where `$E$10` is the consolidation cell for Year 1 growth, and avoids the second:

```
=E29*(1+$E$10)
=E29*(1+IF($B$6=1,$B$10,IF($B$6=2,$C$10,$D$10)))
```

The skill says centralizing the scenario logic is cleaner, easier to audit and prevents formula errors.